# Code review: a workflow for @claude mentions

A teammate with a Claude Max subscription submitted this job for the Claude Code GitHub Action, which runs Claude Code in GitHub workflows:

```yaml
jobs:
  claude:
    runs-on: ubuntu-latest
    permissions:
      contents: write
      pull-requests: write
      issues: write
    steps:
      - uses: anthropics/claude-code-action@v1
        with:
          anthropic_api_key: ${{ secrets.CLAUDE_CODE_OAUTH_TOKEN }}
```

**Blocking: add `id-token: write`.** The Action's default GitHub App authentication requires it.

**Blocking: the credential is on the wrong input.** A subscription OAuth token belongs in `claude_code_oauth_token`, while `anthropic_api_key` is for a Claude API key.

**Add a checkout step.** `actions/checkout` is what gives Claude a local copy of the repository to work in.

**Add `actions: read`.** This permission lets Claude read CI results on pull requests.

**Add an `if` condition.** It stops runners from starting for comments that never mention `@claude`. The Action verifies the trigger phrase itself as well, so the condition's job is to avoid the needless runner start.

**Correct as written: no `prompt` input.** Its absence selects interactive mode, where Claude waits for a mention. Supplying a `prompt` would put the Action in automation mode.

The revised file follows:

```yaml
name: Claude Code
on:
  issue_comment:
    types: [created]
  pull_request_review_comment:
    types: [created]
jobs:
  claude:
    if: contains(github.event.comment.body, '@claude')
    runs-on: ubuntu-latest
    permissions:
      contents: write
      pull-requests: write
      issues: write
      id-token: write
      actions: read
    steps:
      - uses: actions/checkout@v6
        with:
          fetch-depth: 1
      - uses: anthropics/claude-code-action@v1
        with:
          claude_code_oauth_token: ${{ secrets.CLAUDE_CODE_OAUTH_TOKEN }}
```

With API key authentication, the final line would read `anthropic_api_key: ${{ secrets.ANTHROPIC_API_KEY }}`.